A runner that is no longer running right after guided setup of a Claude Code self-hosted environment (a Team and Enterprise public beta) can be restarted in a way that depends on your version. Claude Code v2.1.341 and newer offer to start it again, and you should accept. Older releases make no such offer, so use the instructions in `./runner-setup/CHEAT-SHEET.md`. The runner, which executes cloud sessions on your host, stays up if you exit ahead of the final step, but it can be stopped by that last step of `claude self-hosted-runner setup`.